**EFS rules are per company, right? One checklist covers our meeting recap and our open chat?**

No. With Enterprise Frontier Safeguards (EFS) on Claude Platform, requirements follow each offering's classification, so classify the two separately. The chat is promptable (open-ended instructions and output), so each end customer must be eligible for EFS when you first serve them with it. The recap is non-promptable if only you write the instructions and your product enforces that. It can serve all its end customers, and eligibility is required only of those who store their own safety data and review their own Safety Cases. Classification also determines how many user profiles you need. On a cloud platform, including Claude Platform on AWS, consult the requirements for each kind of offering first.